# Questions and answers about `view` in Claude's text editor tool

Before editing anything, Claude can look at it with `view`, a command of the text editor tool (`str_replace_based_edit_tool`) on the Claude API. Your application carries out the command and returns what it read.

**What can `view` show?**
Three things: a whole file, a chosen range of lines from a file, or the contents of a directory.

**Which parameters does it take?**
`command` must be `view`, and `path` names the file or directory. The third parameter, `view_range`, is optional.

**Does a directory request look different from a file request?**
Only the path changes. These two inputs use the same command, the first to read a file and the second to list a folder:

```json
{"command": "view", "path": "primes.py"}
```

```json
{"command": "view", "path": "src/"}
```

**How is `view_range` read?**
It is an array of two integers, a start line and an end line. Counting begins at 1, so the first line of a file is line 1. An end value of -1 means "continue to the end of the file". For example, `"view_range": [16, -1]` asks for everything from line 16 onward.

**Can `view_range` limit a directory listing?**
No. The parameter applies to files only.

**Must the returned text carry line numbers?**
A result without them is allowed. Prefixed numbers, as in `1: def is_prime(n):`, are still essential if Claude is to use `view_range` successfully on specific sections of a file. The same holds for `insert_line`, the parameter of the `insert` command that sets where new text is added.